The Claude bash tool, which lets Claude request shell commands for an application to run, is available on every model through the Messages API. The supported platforms are the Claude API, Amazon Bedrock, Amazon Bedrock (bedrock-runtime), Claude Platform on AWS, Claude Models on Google Cloud (Anthropic managed), Claude Models on Google Cloud (Google managed) and Microsoft Foundry. The current tool version is `bash_20250124`.